An engineering manager oversees two Claude organizations after a merger and several workspaces within each. Planning costs, he asks how far one Claude Code request can reuse content that another request already processed.

Claude Code's prompt cache is effectively limited to one machine and directory, but that limit comes from what Claude Code places in the prefix, the start of each request. The underlying API cache is broader and has its own boundaries. Caches are isolated between organizations, so his two organizations never share one. On some providers they are also isolated between workspaces within an organization.

Inside those boundaries, two requests share a cache only when three things match: the model, the speed, and the prefix. Identical text sent to a different model, or at a different speed, is a miss. He should therefore plan on no reuse across organizations and check his provider for workspace isolation.